"Copy to project" (Pro, Max, and Ultra plans) adds the chat history from Dispatch, the retired Claude Cowork beta, to the Library of a private project called "Claude Dispatch." The history arrives as a file that Claude can read, so the user can continue where they left off. Very long chats keep only the newest messages. The cap is 20 MiB when copying, while the other export option, "Download files," keeps up to 64 MiB.